**`configs` in `agent_toolset_20260401`: disabling web tools**

The `configs` list of the `agent_toolset_20260401` toolset lets a Claude Managed Agents agent (beta header `managed-agents-2026-04-01`) switch off web search and web fetch. Each entry gives the tool's `name` and sets `enabled` to `False` in Python. The value below, passed as `tools` to `client.beta.agents.create`, disables both tools for an agent whose job doesn't involve the web.

```python
tools=[
    {
        "type": "agent_toolset_20260401",
        "configs": [
            {"name": "web_search", "enabled": False},
            {"name": "web_fetch", "enabled": False},
        ],
    },
]
```